**Expired equals gone, right? If Claude can't use the file anymore, it must have been erased.**

Those are two separate things. After a Files API file passes the expiry set with `expiresInSeconds` at upload, Claude messages can no longer use it: a message that references the file fails. That tells you the file is unusable in messages, but expiry is not a guaranteed-deletion control, so a failed request isn't evidence of erasure. Before you depend on expiry for data handling, read the File expiration part of `https://platform.claude.com/docs/en/build-with-claude/files.md`. In the Anthropic PHP SDK (0.43.0 or later, no beta header), the expiry is set on `$client->files->upload()`, from 3,600 to 7,776,000 seconds, and can't be changed later.